**Getting exactly one tool call from Claude**

Some code expects a single tool call per response. Naming a required tool in the Claude API does not deliver that alone: Claude Haiku 5.5, forced to call `print_sentiment_scores`, also called `calculator` in the same turn for a tweet containing arithmetic. The fix is a third entry in the `tool_choice` object, `disable_parallel_tool_use`, set to `True` in Python:

```python
response = client.messages.create(
    model="claude-haiku-5-5",
    max_tokens=4096,
    tools=tools,
    tool_choice={"type": "tool", "name": "print_sentiment_scores", "disable_parallel_tool_use": True},
    messages=[{"role": "user", "content": query}],
)
```

Here `client` is an `Anthropic()` instance, `tools` lists the tool definitions and `query` is the tweet. Claude Opus 5.5, Claude Sonnet 5.5 and Claude Fable 5.1 refuse forced `tool_choice`, returning a 400.